A multiplayer game server written in Rust uses Claude to write dialogue for its characters. The developer wants each of those requests recorded as a step in the server's monitoring, without wrapping calls by hand.

The Anthropic Rust SDK supports OpenTelemetry through a Cargo feature, so the install command names that feature:

```bash
cargo add anthropic --features opentelemetry-0_33
```

The SDK can then emit a span, a record of one operation, for each request. If the server doesn't use the OpenTelemetry SDK yet, three crates add it with a console exporter that prints spans:

```bash
cargo add opentelemetry@0.33 opentelemetry_sdk@0.33 opentelemetry-stdout@0.33
```

All three are at 0.33 because their version has to match the one in the feature's name. The server registers a tracer provider, the object that creates spans, before the first dialogue request to trace.